**Q: `claude plugin marketplace update claude-community` says "registered from an untrusted source." Meaning?**

Claude Code reserves certain marketplace names for official Anthropic marketplaces, and `claude-community` is one of them. A marketplace is a catalog that Claude Code installs plugins from. Yours is registered under a reserved name, but its registered source isn't an `anthropics` GitHub repository, so the marketplace and its plugins stop loading. The shell command prints:

```text
Marketplace "claude-community" is registered from an untrusted source: The name 'claude-community' is reserved for official Anthropic marketplaces. Only repositories from 'github.com/anthropics/' can use this name. To fix it, remove the marketplace and re-add it from the official source.
```

Run `claude plugin marketplace remove claude-community`, then add the marketplace again from the official `github.com/anthropics` repository.